**Q: I assumed Anthropic's trace export only works with a short list of approved monitoring vendors. Is that right?**

No, that assumption is mistaken. Anthropic's OpenTelemetry export, which is in beta, sends traces to any platform that accepts OTLP, the OpenTelemetry protocol. What decides compatibility is whether your platform can receive OTLP data. If it can, it is able to take in the spans that the export produces for Messages API requests and for Claude Managed Agents sessions. The beta was announced on October 14, 2026, for API accounts.